A designer hands Amara, a front-end developer, a mockup of a new pricing card. Putting the spacing, colors and layout into words would take longer than building it.

Claude Code can analyze images, which is useful whenever a text description would be unclear or cumbersome. After adding the mockup to the conversation, Amara asks for code:

```text
Generate CSS to match this design mockup
```

```text
What HTML structure would recreate this component?
```

Image analysis also works with diagrams, screenshots and more, and one conversation can hold multiple images. Later she might add an error screenshot with "Here's a screenshot of the error. What's causing it?", or a picture of her tables with "This is our current database schema. How should we modify it for the new feature?"